**Can the ngrok plugin for Claude expose SSH or a database from my machine, and not only a web app?**

It can. The `expose-localhost` skill in the Ngrok Agent Skills plugin, listed in the Claude marketplace, exposes a local service to the public internet using ngrok, and it handles both HTTP services and raw TCP. The raw TCP cases named in the plugin's listing are SSH, RDP and databases. The skill starts a tunnel to the local service, and it can optionally add OAuth or a WAF (web application firewall) through ngrok's Traffic Policy. Those two additions are options, so starting the tunnel is the core step.